When a custom slash command fails to show up in Claude Code, four checks apply: the file's directory, its `.md` extension, the validity of its Markdown, and a restart of Claude Code. Broken arguments call for a different list. The author should confirm that placeholders such as `$1` and `$2` are written correctly, that `argument-hint` agrees with how the command is actually used, and that no stray spaces have crept in. Both checklists come from the command-development skill of the plugin-dev plugin in anthropics/claude-plugins-official.